**Q: Overriding a header is harmless, right? I figured `anthropic-version` is just a label that the TypeScript SDK passes along.**

It isn't risk-free. The Anthropic TypeScript SDK sends `anthropic-version` automatically, set to the API version for the SDK's major version. You can replace it for one request through the second argument of `client.messages.create()`:

```typescript
const message = await client.messages.create(
  {
    max_tokens: 1024,
    messages: [{ role: "user", content: "Hello, Claude" }],
    model: "claude-opus-5-6"
  },
  { headers: { "anthropic-version": "My-Custom-Value" } }
);
```

Doing so might result in incorrect types and other unexpected or undefined behavior in the SDK. If you have no specific need for another value, leave the header out and the SDK sends its default.